**`plugin.json` keys and ignored component folders in Claude Code plugins**

A key in a plugin's `plugin.json` can cause the matching default component folder, such as `commands/`, to be ignored silently. Claude Code 2.1.140 (May 12, 2026) started warning about this situation. The warning was shown in three places: `/doctor`, `claude plugin list`, and `/plugin`.